`TracedBrowser(MyBrowser)` illustrates a pitfall of the beta browser toolset in the Anthropic Python and TypeScript SDKs. `MyBrowser` is a driver that serves three members (browser operations), and `TracedBrowser` is a subclass overriding `execute` for tracing. Because of that override, the SDK offers Claude each member that's on by default, including ones nothing in the driver can serve. Disable those in `configs` before using the subclass. This Python example assumes `zoom` and `find` are among the unserved members; list the rest the same way.

```python
browser = TracedBrowser(
    backend, configs={"zoom": {"enabled": False}, "find": {"enabled": False}}
)
```